The Wolfram MCP Server is presented in its Claude Marketplace listing with three example uses: solving complex differential equations, analyzing chemical structures and querying real-time socioeconomic data. For such tasks, the Wolfram listing claims, the server ensures that the AI has the "computational brain" necessary to deliver verified, high-level technical results that can be trusted. That description of trustworthiness is the listing's own claim.